**List Academy Enrollments: credentials and availability**

The List Academy Enrollments endpoint of the Claude API, `GET /v1/organizations/academy/enrollments`, reports members' progress in Claude Academy courses. Its accepted credential is an Admin API key with the `read:academy` scope. Availability is limited to Claude Enterprise organizations. Claude Platform (Claude Console) organizations cannot use the endpoint, and neither can organizations with HIPAA readiness enabled.

```bash
# ANTHROPIC_API_KEY holds an Admin API key with the read:academy scope
curl https://api.anthropic.com/v1/organizations/academy/enrollments \
    -H 'anthropic-version: 2026-10-21' \
    -H "Authorization: Bearer $ANTHROPIC_API_KEY"
```